**`workspace_id` in a Get Cost Report cost item**

`workspace_id` identifies the workspace that a cost is associated with in a response from the Claude API's legacy `GET /v1/organizations/cost_report`. A populated value looks like this:

```json
"workspace_id": "wrkspc_01AbCdEfGhJkLmNpQrStUvWx"
```

The field is `null` in two cases: when the request doesn't group by workspace, and when the cost belongs to the default workspace. Grouping by workspace is requested with the value `"workspace_id"` in the `group_by[]` query parameter. For new integrations, `GET /v1/organizations/analytics/cost` in the Usage and Cost Analytics API is the endpoint to use.